**How to build a reusable QA-check skill with Claude**

Anthropic's Education Report on how people check Claude's work recommends a discernment toolkit, a set of practices and workflows for validating Claude's output as tasks become harder and more complex. In its study of 129 Claude Academy participants, the most confident discerners all had a good one. The report supplies a sample prompt for one tool, a personal QA checklist for a single kind of work. The prompt gives Claude these instructions.

1. **Ask before writing.** Pose four or five short questions in one round: what the work product is and who reads it, what a great version does that an okay one doesn't, how it usually goes wrong, and what you would be most embarrassed to get wrong. Read a good example first if you supply one.
2. **Draft the check.** Turn the answers into five to eight questions specific to your work, most important first, adding no numbers, thresholds, or rules you didn't give. The questions should catch wrong facts or numbers, reasoning or claims you couldn't defend, missing context, and a tone that won't land.
3. **Deliver a skill, not chat text.** The skill takes a draft as pasted text, a file, or a doc link, runs every question in order, and quotes the exact lines that decide each one.
4. **Output a visual scorecard as an artifact.** It opens with a verdict naming the single most important fix, shows a one-row strip of statuses (pass, fail, flagged), and then gives each question a row with status, quoted line, and one concrete fix.
5. **Keep the chat reply to two lines:** the verdict and the counts.
6. **Show the skill for review,** then run it once on your example.